So that an AI agent's protection never rests on one layer alone, Anthropic describes a design in which every layer is meant to enforce its own limits independently. A company can adopt whichever layers suit its setup, because they are modular. The starting layer is the set of safeguards inside the model. Further limits, placed outside the model and applied to the agent's actions, come from Anthropic's Claude Managed Agents and from NVIDIA OpenShell.